`claude-mythos-preview` identifies Claude Mythos Preview, a deprecated model whose retirement date on the Claude API is still to be announced. Its successor is Claude Mythos 5.2, so a request phrased as "mythos preview" resolves to `claude-mythos-5-2` and not to the preview ID. The successor is available to verified organizations only, and other organizations use `claude-fable-5-2` (Claude Fable 5.2).